An automation engineer launches Claude Code from a script and wants its subagents to follow a long set of house rules. The text runs to many pages and is too large to pass on the command line, so he has been cutting paragraphs until it fits.

Claude Code 2.1.261, released September 4, 2026, added a flag for prompts of that size. `--append-subagent-system-prompt-file` reads the subagent system prompt from a file:

```
claude --append-subagent-system-prompt-file ./subagent-rules.txt
```

He saves the full rules in a file, here `subagent-rules.txt`, and passes only the file's path in his script. The flag was added specifically for prompts too large to pass on the command line, so the paragraphs he cut can go back in.